**Decision guide: where to go for each Claude Tag Bundle task**

A Claude Tag Bundle groups connectors, Plugins, repositories, credentials, and domains under one name, as access that Claude can use in a Slack channel or a Slack workspace. Work on a Bundle is divided between claude.ai and the Claude API's beta organization endpoints, and the task decides which one to use.

**You want to change something.**

- To create a new Bundle, use claude.ai or the API; either works.
- To edit an existing Bundle, the same choice applies, with one exception: its connectors can be changed only in claude.ai.
- To delete a Bundle, open claude.ai. Deletion is not possible through the API.

**You want to read something through the API.**

| What you need | Endpoint |
|---|---|
| The Bundle itself | Get Bundle |
| Its Plugins | Get Bundle Plugins |
| Its repositories | Get Bundle Repositories |
| Its credentials | List Bundle Credentials |
| Its domains | List Bundle Domains |

Get Bundle is the wrong choice when the question is what the Bundle lets Claude reach, since its response omits what the Bundle grants. Suppose a teammate asks which repositories and domains a Bundle covers. Answering takes two calls, one to Get Bundle Repositories and one to List Bundle Domains.

If the goal is to read a secret, List Bundle Credentials will not supply it. That endpoint shows a Bundle's credentials and withholds every secret.